Claude for Foundation Models lets one Swift app use Claude beside Apple's on-device model. The beta package works through the same `LanguageModelSession` API, so switching means swapping the `model:` argument. The on-device model is fast, private and available offline, but it is sized for lightweight tasks. Escalate to Claude for larger context, frontier reasoning, or server-side tools such as web search and code execution.

```swift
let claude = ClaudeLanguageModel(name: .sonnet5, auth: .appAttest(clientID: "clid_..."))
let session = LanguageModelSession(model: claude)
```